Several edits to an AI governance practice profile are taken one at a time in Anthropic's claude-for-legal plugin `ai-governance-legal`, with each confirmed before the next begins and no repeat of the full cold-start interview. For every edit, Claude is told to display the existing setting, request its replacement, describe the downstream effects and get confirmation before writing to the config. That procedure comes from the `/ai-governance-legal:customize` skill.